**Q: If the Claude Code GitHub Action already looks for @claude, what's the point of the `if:` line on the job? Seems redundant.**

The two checks happen at different moments. You mean this condition:

```yaml
jobs:
  claude:
    if: contains(github.event.comment.body, '@claude')
    runs-on: ubuntu-latest
```

You're right that the Action verifies the trigger phrase on its own before it responds. The `if` condition serves another purpose: it prevents a runner from starting at all when a comment doesn't contain `@claude`. A workflow listening to `issue_comment` and `pull_request_review_comment` is triggered by newly created comments, including ones that have nothing to do with Claude. The job-level condition filters those out up front, and the Action's own check then confirms the phrase on the runs that do start.